The `max_content_tokens` parameter of Claude's web fetch tool, which caps how much fetched content enters the context, comes with two qualifications. First, the limit is approximate, so the input tokens actually used can vary from it by a small amount. Second, it covers text content only. Binary content such as a PDF is outside its reach, so a setting like `"max_content_tokens": 100000` does not truncate a fetched PDF.